**Q: I'm not a designer at all, and honestly I just need a quick chart and a phone mockup for a post. Is there anything in the Orshot connector for Claude that I can use without making a template?**

There is. The Orshot connector comes with ready-made utility templates, which are prebuilt templates that need no design work from you. Orshot's listing in the Claude marketplace names tweet screenshots, website captures, bar and comparison charts, app store screenshots, phone mockups and background removal, and adds "and more". Your two needs are covered as long as the chart is a bar or comparison chart, since both of those and phone mockups are on the list. The listing presents these templates as a way to start instantly, before you have designed anything of your own.